**Relative path versus `git-subdir`**

Relative path and `git-subdir` are both plugin source types in a Claude Code `marketplace.json` that can point at a subdirectory, and they differ in which repository holds it. A relative path is for a plugin in a subdirectory of the marketplace repository itself. `git-subdir` is for a subdirectory of some other repository.

```json
{ "name": "formatter", "source": "./plugins/formatter" }
```